**Q: Here's our layout: self-hosted Claude Managed Agents on our own server, pointed at a Microsoft Foundry resource. We have several Azure subscriptions and only one has Legacy ZDR. Which one counts for the agents' model calls?**

The one that holds the Foundry resource. If Anthropic has enabled legacy zero data retention (Legacy ZDR) for that subscription, your server's model calls are covered in the same way as other Foundry calls.

When the resource sits in one of your other subscriptions, those calls have no Legacy ZDR coverage, because zero data retention doesn't carry over between Azure subscriptions. You can request it for the right subscription through your Anthropic account team or Microsoft seller, subject to Anthropic's approval. The usual limits remain: only features marked eligible are covered.